`tracestate` is a caller's header that self-hosted Claude Managed Agents 0.20.0 forwards along with `traceparent` when you export traces. This differs from how release 0.18.0 handles trace export. The change matters for systems that are strict about the headers they receive: allow `tracestate` on any MCP server or model gateway that rejects unknown headers. The forwarding is tied to trace export, so the step applies to deployments that export traces.